**Why the shortest file in the repo is complete**

Setting up an event-ticketing assistant on Claude Managed Agents, a developer opens `vaults/team.yaml`, finds a single line, and assumes a colleague forgot to fill in the secret for the booking system.

Nothing is missing. For `ant apply`, the Anthropic CLI command that syncs repository files to the Claude API (`ant` 2.18.0 or later), a vault file holds `display_name`, plus metadata if wanted. It defines the vault as a container and never carries a credential.

```yaml
# vaults/team.yaml
display_name: Ticketing team
```

Credentials have their own command, `ant beta:vaults:credentials create`, whose required `auth` field holds the secret. Send that body with `printf '%s' "$body" | ant ...`, because a here-string can put it in a temp file. A vault file kept outside `vaults/` needs `type: vault`, as a filename never makes a vault.